**Decision Guide: Adapting the Sales/BD Tear Sheet to the Request**

The Sales/Business Development template of the S&P Global plugin's tear-sheet skill (anthropics/financial-services repository) is a briefing for a sales team before a client meeting. Several of its instructions to Claude depend on what the user said, what data came back and how much room is left.

**Did the user say whom they are meeting?**
If so, Claude writes conversation starters, the suggested opening questions, for that persona alone. If not, each starter is tagged with a suggested persona such as CFO, CTO, CDO, VP Engineering, Head of Data or Head of Procurement, because a meeting with a CTO calls for a different opener than one with a CFO.

**Did the user describe the product or service being sold?**
If so, the starters link the prospect's priorities to that offering. If not, they remain rooted in the prospect's strategic themes while the solution framing stays generic.

**Did the tools return relationship data?**
If so, Key Relationships & Ecosystem is filled as four labeled lists (Customers, Vendors / Technology, Partners, Competitors) of 3-5 names apiece, each with a one-line descriptor. If not, Claude writes "Relationship data not available" and continues.

**Is space constrained?**
Sections are cut from the bottom, so Conversation Starters, which is section 7, goes first. When it is kept, it holds 2-3 talking points framed as questions, and each must cite a specific priority from Section 3, Strategic Priorities. The template regards generic questions as useless.